When a new chat message arrives in a Zoom Video SDK for Windows session, the app learns of it through `onChatNewMessageNotify`. From the object passed to that callback it can read the content with `getContent()`, the ID with `getMessageID()`, the sender and receiver with `getSendUser()` and `getReceiverUser()`, and the time as a `time_t` with `getTimeStamp()`. Two `bool` methods, `isChatToAll()` and `isSelfSend()`, complete the set. The Zoom plugin's Windows API reference names this object `IZoomVideoSDKChatMessage`.